**How to prepare for a diligence meeting with `/dd-prep`**

These steps cover `/dd-prep`, a slash command in the private-equity vertical plugin of Anthropic's GitHub repository anthropics/financial-services. Its stated purpose is "Prep for a diligence meeting or expert call."

**1. Identify the meeting type.** Decide which kind of conversation is coming up. The command names three types: management presentation, expert call, and customer reference.

**2. Run the command with its arguments.** It takes a company name followed by a meeting type:

```
/dd-prep [company name] [meeting type]
```

For an upcoming expert call, you would replace the first placeholder with the company's name and the second with "expert call". When you provide details like these, the command tells Claude to use them.

**3. Answer the questions if you gave no details.** You can also run `/dd-prep` on its own. In that case Claude is instructed to ask you for the company, the meeting type, and the topic focus, so have all three answers ready.

**4. Collect the preparation material.** The command directs Claude to load a skill called `dd-meeting-prep`. Claude is then to generate three kinds of output for the meeting: targeted questions, benchmarks, and red flags to probe.

**5. Verify what you receive.** According to the repository's README, nothing in anthropics/financial-services is investment, legal, tax, or accounting advice. It describes its agents' output as draft analyst work product for review by a qualified professional, and it makes you responsible for verifying outputs and for compliance with the laws and regulations that apply to your firm.